**Admin API keys in the Anthropic Ruby SDK**

Admin API keys became readable, updatable, deletable and listable in Anthropic Ruby SDK 2.21.0 on 2026-12-14. The same version added `key_type` and allowed the API key list to be filtered by type and by principal. One of those operations did not last: version 2.24.0, released on 2026-12-21, removed the endpoint that deletes Admin API keys.